**Making a Claude Code mod guard fail closed**

By default, a mod hook that breaks before calling `next` is skipped, so a command it was meant to block goes ahead. To refuse the command in that situation, chain a `.catch` error handler onto the registration returned by `on`; it covers that single hook. Here `guard` is a JavaScript hook function watching Bash and Monitor calls in Claude Code:

```javascript
on('tool.call', { tool: ['Bash', 'Monitor'] }, guard).catch(async ($, e, next) => {
  // guard had already called next, so return what came back
  if (next.called) return next(e)
  return { deny: 'The command guard failed, so this command was not run: ' + next.error.kind }
})
```

The denial text ends with `next.error.kind`, for example `'timeout'` or `'throw'`.